**Q: I'm new to Claude Code in VS Code. Do I have to finish one chat before starting something else? Also, I'd love to try a different solution without re-explaining everything.**

No, the Claude Code VS Code extension can run several conversations side by side. For a separate task, open the Command Palette (`Cmd+Shift+P` on Mac, `Ctrl+Shift+P` on Windows/Linux) and run **Claude Code: Open in New Tab** or **Claude Code: Open in New Window**.

Your second wish calls for a fork, which lets you try another approach while keeping the same conversation history. Wait until Claude has finished responding, then type this in the prompt box:

```text
/fork
```